**Session-level stream in a Claude Managed Agents multiagent session**

The session-level stream in Claude Managed Agents (beta header `managed-agents-2026-04-01`) previews the text of the primary thread while the model generates it. Its live preview does not extend to subagents, the agents that a coordinator delegates work to. A subagent's output appears only once its whole turn has been buffered. If a coordinator hands a task to a researcher that runs for two minutes, someone following the session-level stream sees nothing from the researcher for those two minutes.